Finding which MCP (Model Context Protocol) server handled a tool call in Claude Code doesn't require parsing the `mcp__<server>__<tool>` string by hand. From v2.1.300, the `claude_code.tool` span in the beta OpenTelemetry traces splits that name in two: the server portion goes into `anthropic.mcp.server.name` and the tool portion into `gen_ai.tool.name`. Tools that aren't named in the MCP pattern still get `gen_ai.tool.name`, which then simply matches `tool_name`.